Gustavo manages a community theatre's Slack and is adding Claude to the channels for each production. One of them, left over from last season's musical, answers 404 although he knows the channel was once there.

A check runs before the beta Claude Tag API sets a channel up through `POST /v1/organizations/claude_tag/slack_channels`. Claude's Slack app confirms three things with Slack:

1. The channel is in the workspace.
2. The channel is not archived.
3. The channel is visible to the app.

A channel that fails the confirmation returns 404, so that status does not necessarily mean the channel is gone. Gustavo goes through the three points in Slack. The channel belongs to the right workspace, but it was archived after closing night, which accounts for the response.